**Listing one greeting plugin for a team**

To offer teammates a single Claude Code plugin called `my-first-plugin`, kept in the `plugins/` folder of a directory named `my-marketplace`, a few lines of JSON are sufficient. They name the catalog and its owner, describe it, and point to the plugin by a path from `my-marketplace/`:

```json
{
  "name": "my-marketplace",
  "description": "Plugins for my team",
  "owner": { "name": "Your Name" },
  "plugins": [
    {
      "name": "my-first-plugin",
      "source": "./plugins/my-first-plugin",
      "description": "A greeting plugin to learn the basics"
    }
  ]
}
```

Saved as `.claude-plugin/marketplace.json` in that directory, this is the marketplace file.